**Refusing an action, and who sees the reason**

A team lead wants Claude Code to refuse risky commands and to refuse to start when a setup check fails. His command check works, but the startup check only prints a message and the session carries on.

Both checks are hooks, shell commands that Claude Code runs at lifecycle events, and both use exit code 2. That code blocks the action, and the script writes its reason to stderr:

```bash
echo "Blocked: this command is not allowed" >&2
exit 2
```

Where the reason goes depends on the event. Claude may receive it as feedback so it can adjust, as with `PreToolUse`. On other events the user sees it. With `ConfigChange` and `Elicitation`, no message appears at all.

Some events can't be blocked. `SessionStart` is among them: exit 2 there shows stderr to the user and execution continues, which explains what he saw.